**An accepted token leaves one test to run**

Imagine an administrator who has moved a Claude Enterprise MCP tunnel behind the company's HTTP forward proxy and finds the tunnel client's log in good order. That log shows that Anthropic accepted the connect token, which is what `relay authenticated` means. The administrator should not mark the verification as done at this point, whichever deployment method the install uses, because the procedure has a further step. The remaining step is to test the tunnel with a tool call.